**Will memory files always be gone from the host once a session's worker stops?**

Not always; it depends on how the worker stops. In a self-hosted Claude Managed Agents sandbox, the SDK worker (`EnvironmentWorker` in Python, TypeScript or Go) keeps a local working copy of each attached memory store under `/mnt/memory/`. When the worker goes through teardown, it deletes that copy. When the worker is killed, the files stay where they are.

Plan for the second case on any host that outlives its workers. The working copy sits on your infrastructure, and permissions and isolation between sessions sharing a filesystem are your responsibility, so leftover directories are yours to deal with. The store itself remains hosted by Anthropic with its version history.